Why would reading a Claude Tag Bundle, or deleting one of its credentials, come back as `403` when nothing is being added? In the Claude Tag API, a beta available only to Claude Enterprise organizations, one explanation is that the organization uses a customer-managed encryption key (CMEK). Such an organization may be refused on a domain entry or credential deletion and on a repository or plugin update that only removes. It may also meet a `403` lacking an `error_code` on any request, reads among them, so client code shouldn't assume that field is present.